Workflows, the predefined series of calls to Claude, have two downsides. First, they are far less flexible than agents (the pattern where Claude plans its own tool use), since a workflow is dedicated to solving specific types of tasks. Second, the user experience is generally more constrained, because the exact inputs to the flow have to be known.